After a merger, the content manager at a travel agency has to tidy a shared Cloudinary library. Some directories are missing, some sit in the wrong place, and some are obsolete. He also wants to link items that belong together, such as a tour video and its poster image, and undo old links that no longer apply.

The Cloudinary Asset Management MCP Server, which can be added to Claude from the Claude marketplace, has tools named for each part. Folders are managed with `create-folder`, `move-folder`, and `delete-folder`, which correspond to his missing, misplaced, and obsolete directories. Links between assets, which the tool names call asset relations, have their own pair: `create-asset-relations` to make them and `delete-asset-relations` to remove them. In all, three tools cover the folder work and two cover the relations.